Tomás runs a loop that retires several old test setups for a recipe-suggestion agent. He keeps a spreadsheet of what has been cleaned up, and he wants each Claude API reply to tell him which row to cross off.

Each pass of his loop calls the beta Delete a Memory Store endpoint, `DELETE /v1/memory_stores/{memory_store_id}`, and receives a `BetaManagedAgentsDeletedMemoryStore` object. The field to read is `memory_store_id`, a string with the ID of the deleted memory store, in the form `memstore_...`. Matching it against the spreadsheet identifies the row.

The ID in the reply serves as a record only. The store it names is no longer retrievable, and neither are its memories or their versions, so Tomás can't use that identifier to fetch the content back afterwards. A deprecated `id` field holds the same ID, and `memory_store_id` is the one to use.